An open-source contributor wants to fix a layout glitch in the progress display and needs to know where the code starts and how to check a change. For the Code Modernization plugin's early-access live progress pane, the module is `hooks/register.ts`. It binds the engine at `session.start` and wires the hooks, and everything it calls is a plain function under `hooks/`. Two commands check the work:

```sh
claude plugin test .
tsc -p .
```

The first runs the tests in `tests/`, which cover parsers, layout, estates in eight stacks, and the hooks through the engine's own `$`. The second typechecks them against the declaration file that `/plugin-types` writes into `.claude/types/`. The hooks target a Claude Code feature that may change between releases.